Safety Case review in Enterprise Frontier Safeguards (EFS) splits along bucket ownership when a platform serves the customer:

- The platform holds the customer's bucket: the platform's team does the review.
- The customer holds their own bucket: the customer reviews their Safety Cases, and the platform can't respond to them.

In either arrangement the platform stays its customers' contact for Safety Cases. The Enterprise Frontier Safeguards FAQ doesn't cover a company that gets EFS through a platform.